**Annotated transcript: the identifying headers on a Claude API response**

Below is the top of a successful Claude API response, with notes on each line.

```http
HTTP/1.1 200 OK
request-id: req_018EeWyXxfu5pfWkrYcMdjWG
anthropic-organization-id: 0d0e7a3b-52f1-4c7e-9a51-3f6f2f7c1b9e
anthropic-workspace-id: wrkspc_01JwQvzr7rXLA5AGx3HKfFUJ
```

*The trio.* `request-id`, `anthropic-organization-id` and `anthropic-workspace-id` arrive side by side. The last one concerns workspaces, the units that divide an organization's API usage by project, environment or team.

*What the last line means.* Its value starts with `wrkspc_` and names the workspace that the request's API key or access token resolved to. A request that lands in the organization's default workspace gets the header as well, carrying that workspace's ID.

*What it proves.* The ID confirms whose usage, cost and rate limits this request counted toward.

*What the ID alone does not show.* To tell whether it belongs to the default workspace, pass it to the Get Workspace endpoint using an Admin API key. The default workspace comes back with `"name": "Default"`.

*Where it leads.* Find the ID on the Workspaces page of the Claude Console to learn the workspace's name. Choose that name in the workspace picker on a page such as Files, and you can locate the request's resources: sessions, files, message batches and skills.

*When the last line is not there.* Two cases drop the header. One is a credential that resolves to no workspace, as on Admin API requests. The other is a request that fails before authentication completes, such as one rejected with a 401 error.